`UserPromptSubmit`, `PostToolBatch`, `Stop`, `TeammateIdle`, `TaskCreated`, `TaskCompleted`, `WorktreeCreate`, `WorktreeRemove`, `MessageDisplay`, and `CwdChanged` are Claude Code hook events without matcher support. A matcher normally filters when a hook fires, but these events fire on every occurrence. Adding a `matcher` field to one of them has no effect, since Claude Code silently ignores it.

```json
{
  "hooks": {
    "Stop": [
      {
        "hooks": [
          { "type": "command", "command": "/path/to/on-stop.sh" }
        ]
      }
    ]
  }
}
```